**Haven't chosen a cloud yet: where does Claude handle other languages?**

*We're still comparing vendors. The app only makes Messages API calls, mostly in German and Indonesian. Does that narrow our hosting options?*

It leaves seven platforms open. Through the Messages API, Claude's multilingual support has the status Available, for all models, on each of these:

- Claude API
- Claude Platform on AWS
- Claude Models on Google Cloud (Anthropic managed)
- Claude Models on Google Cloud (Google managed)
- Amazon Bedrock
- Amazon Bedrock (bedrock-runtime)
- Microsoft Foundry

The platforms differ only if you later want Managed Agents. Multilingual support through that API is listed for the first three entries: the Claude API, Claude Platform on AWS, and the Anthropic managed Google Cloud offering.